**`inference_data_privacy.safeguards_storage` in the Admin API (Python)**

`inference_data_privacy.safeguards_storage` is the workspace field that attaches your bucket for Enterprise Frontier Safeguards (EFS, in beta) customer-owned storage. It matches **Sealed Safety Data storage** in the Claude Console. Send `POST /v1/organizations/workspaces/{workspace_id}` with the field set to type `external` and your bucket's ID. In Python:

```python
client = anthropic.Anthropic()

workspace = client.beta.organization.workspaces.update(
    "wrkspc_01JwQvzr7rXLA5AGx3HKfFUJ",
    inference_data_privacy={
        "safeguards_storage": {
            "type": "external",
            "external_storage_id": "estrg_01SDCCSbTxrXDpWc1phhtcfK",
        },
        "human_review": {"type": "disabled"},
    },
    betas=["efs-2026-10-01"],
)
```

After a successful request, the bucket's status becomes `active`.